Given one afternoon to lower the running cost of a Claude-based real-estate listing researcher, a developer opens the prompt and starts tightening sentences from the top.

A different first pass pays better: audit for instructions that set off redundant actions, and trim wording only afterwards. The measured evidence is lopsided. "Verify twice" added 48% to per-case cost and "be maximally thorough" added 39%. Together the pair cost roughly twice as much as all the other measured cost-adding patterns combined. Inert text, by contrast, was nearly free when cached.

In practice the developer reads each instruction and asks whether it causes a repeated lookup, more deliberation or a tool call the task does not need. Existing transcripts show whether those actions really happen. The candidates are then tested against the app's eval to confirm that quality holds.